**Q: OpusClip's revenue team already runs a lot of its work through Claude Code. What did they say comes next?**

OpusClip, the AI video clipping platform, said its next step was to shift from on-demand workflows to proactive ones. Its B2B revenue team had built go-to-market workflows with Claude Code that run when someone triggers them, for example by typing a slash command such as `/renewal-analysis`, or that arrive on a schedule, like the weekly revenue report. The stated goal in Anthropic's OpusClip case study was agents that flag risks and surface insights continuously, rather than waiting for a slash command or a scheduled report. OpusClip described this as a direction the team was building toward, not as something already finished.